After Mei turned on Anthropic-run search in her travel-planning app, her rendering code began meeting items in the response that it did not recognize. She had assumed every item would be plain text.

A Claude API response that uses server tools, the tools Anthropic executes on its own infrastructure, carries new block types next to the regular `text` blocks. A `server_tool_use` block records the tool call, and a tool result block carries the tool's output. In the Anthropic Python SDK, the call block exposes `block.name` and `block.input`, so Mei checks the type before reading, where `response` is the return value of `client.messages.create`:

```python
for block in response.content:
    if block.type == "server_tool_use":
        print(f"Tool call: {block.name} {block.input}")
    elif block.type == "text":
        print(block.text)
```

With the code execution tool, the result block's type is `bash_code_execution_tool_result`.